Typing `:heart:` in the Claude Code prompt input turns the text into its emoji by default, and typing `:` followed by a shortcode brings up emoji suggestions. If you want Claude Code to neither suggest emoji nor replace shortcodes, one Boolean handles both. Set `emojiCompletionEnabled`, which defaults to `true`, to `false` in whichever settings file suits you, since user, project, local, and managed settings all accept it.

```json
{"emojiCompletionEnabled": false}
```